**I want the re:Invent coding agent demo to build my own app instead of Canopy. Where do my files go?**

Anthropic's Long-Horizon Coding Agent Demo (`anthropics/riv2025-long-horizon-coding-agent-demo`, built for AWS re:Invent 2025 and now archived) gives every project its own directory under `prompts/`, named after the value you later pass as `PROJECT_NAME`. For a project called `myapp`, the layout is:

```
prompts/
  myapp/
    BUILD_PLAN.md         # Required: full project specification
    EXAMPLE_TEST.txt      # Optional: example test for the agent to follow
    DEBUGGING_GUIDE.md    # Optional: project-specific debugging tips
```

Only `BUILD_PLAN.md` is mandatory. The example test shows the agent a pattern to follow when it writes tests, and the debugging guide carries tips that apply to your project alone. The repository is no longer maintained and is provided as-is for reference.